**Q: I'm writing a stream parser for the beta Messages API and handling block types one by one. When a model hands over to a fallback model, should I buffer deltas for that marker the way I do for text?**

There is nothing to buffer. The marker is the `fallback` content block, which shows where one model's output gives way to the next, and streaming treats it like a server-tool content block. It arrives through the standard `content_block_start` / `content_block_stop` pair and carries no deltas. Your parser needs no special event type for it, and it shouldn't wait for deltas between the start and the stop. The block appears only at hops where a preceding model actually ran in the turn and declined, so a stream from `POST /v1/messages` may not contain one at all.